**Our backend services reach Claude on Google Cloud, and one prototype uses Claude Platform API access. Will Inference hooks screen that traffic?**

Neither path is screened. Inference hooks are a Claude Enterprise feature in which Anthropic asks your AI security server, an HTTPS service that you or your security vendor operate, to allow or deny each governed request before the model runs. Claude Platform organizations, meaning API access through the Platform, are out of scope. The feature also isn't available on Google Cloud or on Amazon Bedrock. What a hook does govern is conversations in the Claude products of a Claude Enterprise organization, such as claude.ai, Cowork and Claude Code.